**`workspace_id` in the Anthropic Terraform provider block**

`workspace_id` is an optional argument on the Claude API that adds a workspace check to the required organization pin.

```hcl
provider "anthropic" {
  organization_id = "00000000-0000-0000-0000-000000000000"
  workspace_id    = "wrkspc_00000000000000000000000"
}
```

The argument normally doesn't select a workspace. The credential decides where the provider acts, and a credential that acts in another workspace makes the provider stop with an error. One exception exists: a personal or service account key scoped to the organization acts in the workspace that the argument names. Workspace IDs are listed under Workspaces in the Claude Console.